`GET /v1/organizations/rbac_groups/{rbac_group_id}` is the Admin API endpoint that returns a single Claude Enterprise (claude.ai) group, identified by its `rbac_group_`-prefixed ID. It requires the `read:rbac_groups` scope on the Enterprise Admin API key. The Python SDK wraps it as `client.beta.organization.rbac_groups.retrieve`, and the returned object exposes `id`, `name` and `source_type`.

```python
client = anthropic.Anthropic()

group = client.beta.organization.rbac_groups.retrieve(
    "rbac_group_01UvWxYzAbCdEfGhIjKlMn"
)

print(f"id: {group.id}")
print(f"name: {group.name}")
print(f"source_type: {group.source_type}")
```